**Two clocks in the approval flow**

Ten minutes and five minutes are the deadlines that an app faces while a customer approves a connection in Claude Platform OAuth (beta). The five-minute limit belongs to the authorization code, which can be exchanged only one time. The ten-minute limit means that an approval link built well ahead of time or opened a second time won't work, because the value inside it expires and can't be reused. That value is the `request_uri` from the pushed authorization request (PAR) endpoint.